**Compliance API** is the label on the toggle an admin uses while setting up Anthropic's Compliance API, and that same toggle later switches the API off. Switching it off has a permanent cost: activity and transcripts that go uncaptured during the off period can't be recovered afterward, even once the API is on again. One exception limits the control. A Claude Console organization with Enterprise Frontier Safeguards can't turn the Compliance API off by itself.